`capabilities.effort`, as shown in the example response of the Claude Models API's Get a Model endpoint (`GET /v1/models/{model_id}`), reports effort support at two levels of detail. An overall `supported` flag covers effort as a whole, and five entries, one for each effort level (`low`, `medium`, `high`, `xhigh` and `max`), hold their own `supported` flags.

```json
"effort": {
  "high": { "supported": true },
  "low": { "supported": true },
  "max": { "supported": true },
  "medium": { "supported": true },
  "supported": true,
  "xhigh": { "supported": true }
}
```